**Q: My MCP tool has a decent overall description, but I'd love to explain what each individual argument means so Claude knows what to pass. Is there a spot for that in the Python SDK?**

Yes. In version 1 of the MCP Python SDK (`"mcp[cli]<2"`), you describe each parameter with `Field(description="...")`, which comes from `from pydantic import Field`. These field descriptions help Claude understand how to use the tool. In this example, `docs` is a dictionary of document IDs and content:

```python
from mcp.server.fastmcp import FastMCP
from pydantic import Field

mcp = FastMCP("DocumentMCP", log_level="ERROR")

@mcp.tool(
    name="edit_document",
    description="Edit a document by replacing a string in the documents content with a new string."
)
def edit_document(
    doc_id: str = Field(description="Id of the document that will be edited"),
    old_str: str = Field(description="The text to replace. Must match exactly, including white space."),
    new_str: str = Field(description="The new text to insert in place of the old text.")
):
    if doc_id not in docs:
        raise ValueError(f"Doc with id {doc_id} not found")

    docs[doc_id] = docs[doc_id].replace(old_str, new_str)
```

The `old_str` description shows how a field can state a requirement such as exact matching.